Once a month is reconciled in Anthropic's small-business plugin, the forecasting and publishing steps that follow may cite the figures but may not change them: no transaction is recategorized downstream and no revenue is restated. Ownership of the books sits with month-end-prep, which runs first. "Do not restate a number downstream" is how the close-month skill words the rule for its three-step chain.